An industrial parts distributor wants mechanics to find components by describing them, but the catalog is full of trade jargon and in-house names, and the search box handles heavy traffic. The lead developer has three vendors that convert text into vectors and no basis for ranking them.

She is choosing an embeddings provider, a vendor of models that represent text as numbers to measure semantic similarity. Anthropic offers no embedding model itself, and it suggests three factors to consider.

The first is dataset size and domain specificity: larger or more domain-specific training data generally produces better in-domain embeddings. The second is inference performance, meaning embedding lookup speed and end-to-end latency, which is particularly important for large-scale production deployments like hers. The third is customization: options for continued training on private data, or specialization for very specific domains. Customization can improve performance on unique vocabularies, so she should ask each vendor about it.